**Briefing: The Eight Tools of the Enterpret Integration for Claude**

*What it is.* Enterpret appears in the Claude marketplace under the tagline "Get answers from unified feedback of your customers." Connecting it lets users analyze customer feedback and voice of customer data, meaning what customers say about a product or company, inside Claude. The listing carries an "Add to Claude" link.

*What it provides.* The integration supplies eight tools. Four of them have the word "graph" in their names:

```
get_graph_schema
run_graph_query
search_graph_values
search_graph_fields
```

The remaining four are these:

```
get_organization_details
get_query_examples
find_user_quote
resolve_taxonomy_scope
```

*Who it is for.* The intended users are three kinds of team: Product, CX (customer experience) and support.

*How people use it.* Although `run_graph_query` and `get_query_examples` both mention queries in their names, the marketplace listing says that users need no query language. It says the same of dashboards, and it sums up the method in two words: "Just ask."

*What the listing claims about evidence.* According to the listing, every insight links back to the real customer conversations behind it. A Product, CX or support team member who receives a finding through Enterpret is therefore, on that claim, given a route from the finding to the conversations that produced it.